Slackbot, an assistant that users hand tasks to, was the subject of a customer testimonial on Anthropic's Claude Platform page comparing Claude Sonnet 5.5 with Sonnet 5. With none of its prompts changed, the customer said, Sonnet 5.5 did better on almost all of its offline Slackbot evals. It also used fewer steps and about 14% fewer output tokens. The customer said quality and speed matter most when someone gives Slackbot a task.